**Q: We just finished hooking our MCP server up to a production authorization server, and a few parts of the spec didn't fit well. Does anyone want to hear about that?**

The Authorization Interest Group of the Model Context Protocol (MCP) does. Deployment experience reports are in its scope: accounts of how implementers integrated the current MCP authorization spec with real authorization servers, and where the spec falls short. The current spec here means OAuth 2.1, RFC 9728 Protected Resource Metadata, RFC 7591 Dynamic Client Registration, and Client ID Metadata Documents. The parts that didn't fit belong in your report alongside the parts that worked. You can post it in a thread in the `#auth-ig` Discord channel or present it on the group's call.